Keiko is reconciling Claude for M365 traces on her Claude Enterprise organization's custom OpenTelemetry collector and expects a record for every tool Claude asked for. Some are missing by design.

With a Claude account sign-in, Claude for PowerPoint can build slides through `delegate_slides` workers. A worker call dropped without running has no `agent.tool_execution` span: one in a reply that is cut off at its length limit, that arrives after the worker's last look at its slide, after Stop, or after the worker's time limit, or that also holds a provider-run tool.

A worker's web search, web fetch, tool search, or code execution has no span either; the worker is stopped when that reply arrives. Neither does a web search run by the check behind Word's `explain_edits` tool. These latter calls show only as the `agent.subagent_stream` spans of the model requests that made them.